Customized Docker Compose stacks of self-hosted Claude Managed Agents need their details exported in the upgrade terminal. A custom project name goes in `COMPOSE_PROJECT_NAME`. For a stack with extra Compose files, the full set has to be spelled out, with `docker-compose.yml` and any `docker-compose.override.yml` among them. That list belongs in `COMPOSE_FILE`, as in `export COMPOSE_FILE=docker-compose.yml:docker-compose.egress.yml`.